Nadia has just set up a study tool on her laptop, and every single case citation in her first brief comes back tagged for checking. A note at the top says nothing was confirmed, and she suspects something is broken.

Nothing is broken. Nadia is using the law-student plugin from Anthropic's claude-for-legal repository without a research tool connected. In that state every citation is tagged `[verify]`, and the reviewer note above each deliverable records that sources weren't verified. The plugin works either way, but it does more of the verification for her when a research tool is connected. Its README gives this advice: "Connect a research tool first — the citation guardrails depend on it." Nadia can connect one of the plugin's legal research connectors, CourtListener or Descrybe, so that citations retrieved through it are tagged with their source.